**We run a lot of sign-offs through Adobe Workfront. Which tools in the Claude plugin work on the approval workflows themselves?**

Four tools in the Adobe Workfront plugin for Claude deal with approval workflows. `approvals_get_approval_info` gets information about an approval. `approvals_create_or_update_approval_workflow` is a single tool that covers both creating a workflow and updating one. `approvals_create_approval_from_template` creates an approval from a template, and `approvals_delete_approval_stage` deletes a stage of an approval. These readings follow the tool names shown on the plugin's Claude marketplace listing, which lists the tools by name only. Taken together, the four names cover getting, creating, updating and deleting, with deletion aimed at an approval stage.